`/v1/organizations/api_keys` is the Claude Admin API path for an organization's API keys. Two operations are listed for it, `list` and `update`. The Python SDK exposes them on `client.beta.organization.api_keys`, and the `ant` CLI exposes them on `ant beta:organization:api-keys`, spelled with a hyphen. On API version `2026-10-21`, API key responses no longer include `workspace_id` and report `scope` in its place, with no error to flag the change.

```python
for key in client.beta.organization.api_keys.list():
    print(key)
```